**Tracking support contact changes beyond the routing mode**

An organization's support contact configuration is spread over three update types in the Compliance API's `claude_organization_settings_updated` activity, returned by `GET /v1/compliance/activities`. The routing mode is `support_contact_mode`. A change to the designated groups arrives with an array of strings (or null) in `current_value` and `previous_value`, under `support_contact_designated_groups`. A change to the on/off setting for always including admins and owners arrives with booleans (or null) in those fields, under `support_contact_always_include_admins_owners`.